Merged pull requests have doubled on a product manager's team since it adopted AI coding tools, but users of the meal-planning app she runs haven't seen a new feature any sooner. She is unsure whether to call the rollout a success.

Andy Fang, co-founder and CTO of DoorDash, described a stricter test in the Office Hours with Boris Cherny interview. He said DoorDash ultimately wants customer value delivered faster. The proof he looks for is not only code getting merged but "customers seeing the product live faster," which he called "the ultimate success metric." He also noted that this isn't purely an engineering matter, because delivery involves design and cross-functional support. Measured the way Fang describes, the product manager would look at how soon features reach customers, counting design and other functions as part of that path, and treat merge counts as only part of the evidence.